The report template of the earnings-analysis skill, part of the earnings-reviewer plugin in Anthropic's anthropics/financial-services repository, assigns its first five pages to three parts. Page 1 carries the Earnings Summary. Pages 2-3 hold the Detailed Results Analysis. Pages 4-5 are given to Key Metrics & Guidance. The template describes an earnings update report produced as a DOCX file.